**We track a lot of storefronts and search terms on a schedule in Local Falcon. How much of that can be handled from Claude?**

The Local Falcon MCP server, available as a plugin in the Claude marketplace, manages scheduled campaigns across multiple locations and keywords. Eight of its listed tools deal with campaigns. Setup and editing go through `createLocalFalconCampaign` and `updateLocalFalconCampaign`. For controlling a campaign's activity there are four tools: `runLocalFalconCampaign`, `pauseLocalFalconCampaign`, `resumeLocalFalconCampaign`, and `reactivateLocalFalconCampaign`. Resuming and reactivating are separate tools in the listing. The remaining two, `listLocalFalconCampaignReports` and `getLocalFalconCampaignReport`, cover campaign reports.